**Overnight Managed Agents session paused for tool approval. Does it time out? Can I just auto-approve everything?**

It doesn't time out. A Claude Managed Agents (beta) session that pauses for approval waits indefinitely, so an unattended run needs a client that either answers the paused calls or interrupts the session. In a session with async tools, one call waiting for approval doesn't halt the agent's other work.

Blanket approval removes the protection. A client that allows every paused call without putting it in front of a person amounts to the `always_allow` permission policy, under which calls run with no approval. Review each paused call before allowing it, and set up an alert on idle sessions.